The current Claude tokenizer was introduced with Claude Opus 4.7. With it, 1M tokens corresponds to roughly 555k words, or about 2.5M Unicode characters. Models that came before it fit more text into the same count, about 750k words per 1M tokens. The 555k figure is the one to use when sizing the 1M-token context window of Claude Opus 5.6.